A finance controller at a wholesale company is tired of month-end figures that differ from one spreadsheet to the next. Browsing add-ons for Claude, he wants to know which one was made with his kind of team in mind and what he needs before starting.

The Millentic connector fits that description. Its Claude marketplace listing says it is "built for finance and operations teams who need reliable numbers and want their reporting under control." Its purpose has two sides: querying business data, and building dashboards, automations and internal apps.

One condition applies before any of this works: the connector requires a Millentic account. Millentic is the service that connects business systems to a company's own data warehouse, so the controller needs that account in addition to adding the connector to Claude.